**Seeing bash commands and MCP/skill names in Claude Code telemetry**

To see which bash command or which MCP/skill name lay behind a tool decision in Claude Code telemetry, look at `tool_parameters` on the `tool_decision` event. Claude Code 2.1.157 (May 29, 2026) started putting that data on the event, but conditionally. The condition was an environment variable set to `1`, and its name is `OTEL_LOG_TOOL_DETAILS`.

```bash
OTEL_LOG_TOOL_DETAILS=1 claude
```